**Q: I love the idea of a top Claude model planning the work and farming it out to cheaper ones. For what kind of job does that save money?**

This is the orchestrator pattern, and it buys something only when there is bulk to hand off: many independent pieces, ideally too many for one context window.

The measured results are mixed. On work larger than any context window, it cost about half as much as the frontier model working solo, for a lower score. On routine search work it paid as tail insurance, at about half the average cost and less still on the most expensive tasks. That result reversed on the harder full set, so validate it on your own Claude API workload.